To compare two checkout button colors, a user can ask Claude to create an A/B test whose control uses `#007bff` and whose variation uses `#28a745`. Similar requests cover making a feature flag named `new-checkout` with a default of `false`, getting a summary of the last 20 experiments, and looking up in the GrowthBook docs how to set up a fact metric. These four requests are the usage examples given for the Growthbook plugin, an MCP server in the Claude marketplace.